`prefersReducedMotion` is a Boolean Claude Code setting that tones down interface animation. When it is `true`, Claude Code reduces or turns off animations such as the spinner, shimmer, and flash effects. The default is `false`, which behaves the same as leaving it unset: animations show. Any settings file can hold it (user, project, local, or managed), and `/config` lists it as **Reduce motion**.

```json
{
  "prefersReducedMotion": true
}
```